**Comparing the setting groups in the corporate-legal practice profile**

The corporate-legal plugin in Anthropic's claude-for-legal repository stores a user's preferences in a practice profile, which the `/corporate-legal:customize` skill displays and edits. Some groups belong to one practice module, and others stand apart from the modules.

| Module group | Adjustable settings |
|---|---|
| M&A | Materiality thresholds (contract value, headcount, revenue); data room platforms trusted; AI bulk-review trust level (Luminance / Kira); deal-team briefing cadence |
| Board & Secretary | House consent format; signatory preferences; committee structure |
| Public Company | Reporting calendar; disclosure controls; 10-K/10-Q review timing |
| Entity Management | Entity table; registered agent; filing jurisdictions; annual report calendar |

Whether each of these four modules is on is recorded separately, under Active modules. Toggling a module changes which skills prompt the user for setup.

| Other group | What it holds |
|---|---|
| Risk posture | Conservative, middle or aggressive, with what each means for diligence materiality and disclosure schedule scope |
| People | Deal team; board secretary; entity management owner; escalation chain |
| Workflow | Matter workspaces (deal rooms); closing checklist location; VDR (virtual data room) watcher cadence |
| Integrations | Status and fallbacks for Box, Intralinks, Datasite, CT Corp and Slack |

Similar-sounding items sit in different places. The reporting calendar is a Public Company setting, while the annual report calendar is an Entity Management setting. The people on the deal team are listed under People, but how often that team is briefed is an M&A module setting. Trusted data room platforms appear under M&A, whereas the status of Box, Intralinks and Datasite is shown under Integrations.